**Q: Any example of a Claude Code skill that runs subagents?**

Anthropic's April 7, 2026 guide "How and when to use subagents in Claude Code" gives one: a deep-review skill for comprehensive code review. Typing `/deep-review` triggers a three-part analysis by subagents on demand. Subagents are isolated Claude instances, each with its own context window, that do a task and return only the result. The slash command is one of two ways into the skill. Its description mentions reviewing staged changes before commits, so Claude can also reach for it automatically when that context comes up. Skills in Claude Code are reusable workflows defined in `.claude/skills/`, and they load either on explicit invocation or when the current task matches the description field.